A night-shift support engineer at a hotel chain can log ordinary staff out of Claude without trouble. When he tries the same call for a coworker who is a membership admin, it fails with `403`.

The response body's `error.details.error_code` reads `cannot_sign_out_membership_admin`. The Claude API's Sign Out User endpoint (`POST /v1/organizations/users/{user_id}/sign_out`) returns it when the target member is a membership admin and the person that the API key or token belongs to is not allowed to sign out membership admins. The refusal depends on who stands behind the credential, so resending the same request changes nothing. The call has to be made with a key or token of someone who is allowed to do it.

The endpoint is in beta for Claude Enterprise organizations, and each request must include `anthropic-beta: admin-user-sign-out-2026-10-08`.